Minimal container images lack a writable home directory, which is a problem for the Claude apps gateway because it needs a writable directory for its state. The user account is not the constraint, as the gateway runs under any user. A writable location such as `/tmp/.claude` solves it, and the variable to set to that location is `CLAUDE_CONFIG_DIR`.